# Pull Request: One Live Pane per Subagent

**Context.** Our console displays a Claude Managed Agents (beta) multiagent session, in which a coordinator delegates to subagents and each agent runs in a separate thread. Live previews are text fragments (deltas) delivered while the model generates, and a client opts in with the `event_deltas[]` parameter.

**Problem.** The console passed `event_deltas[]` on the session-level stream and expected subagent text to appear. Previews on that stream are scoped to the primary thread, which is the coordinator's. A child thread's previews are never cross-posted to it, whatever parameters are supplied, so the subagent panes stayed blank.

**Changes.**

1. The session stream stays open and now drives discovery. On `session.thread_created`, the console takes `session_thread_id` as the thread to watch and `agent_name` as the pane title. A non-null `workflow_run_id` adds a badge with the ID of the dynamic workflow run that owns the thread. For any other thread the field is `null`.
2. Each pane opens that thread's own stream, with the brackets of the parameter URL-encoded:

```
GET /v1/sessions/{sid}/threads/{tid}/stream?event_deltas%5B%5D=agent.message
```

3. The shared text buffer is gone. Every connection, including the session-level one, gets its own accumulator.
4. A pane's read loop exits when `session.thread_status_idle` arrives on its thread stream.

**Known limit.** Only plain assistant text is previewed. What a subagent sends back to its coordinator is not part of the preview, so a pane shows what the subagent writes as an assistant message in its own thread and nothing of the reply.

**Reviewer checklist.**

- With three subagents running at once, no pane contains another thread's text.
- The coordinator pane still previews from the session-level stream.
- Connections close after the idle event instead of staying open.